**A shared API key compared with Workload Authorization Grant in Claude Tag**

An organization whose agents in Claude Tag need to reach its systems can give them a shared API key, or it can use Workload Authorization Grant (WAG). WAG is an open standard, built on OAuth, that Anthropic offers in place of the shared key. It is in public beta for Claude Tag.

*Who holds the credential.* A shared API key is one credential used by several agents. Under WAG, each agent has its own.

*How long it lasts.* The credentials that agents receive through WAG are short-lived.

*Tracing activity.* Agents that use a shared key all present the same credential. Anthropic says that WAG's per-agent credentials let an organization trace each agent across its systems.

*Removing one agent.* According to Anthropic, WAG lets an organization cut off a single agent without replacing a shared key. As an example, if three agents in Claude Tag each hold a WAG credential and one of them should lose access, the organization cuts off that one agent, and there is no common key to swap out.

*Getting started.* WAG begins with the organization's OAuth authorization server. The organization connects that server in Claude Tag, under Admin settings > Claude Tag > Federated agent access.